**Testing an embedded verification step in Claude Code**

An embedded verification step is a check appended to the body of a Claude Code skill so that it runs whenever the skill does. Delba de Oliveira's July 22, 2026 article on verification loops says to confirm it by invoking the skill on a fresh task and watching for the new step in the output. When the step does not run, the cause is that the skill's description or its earlier instructions aren't pulling the appended check in.